A support team lead wrote careful instructions telling Claude how to summarize the week's tickets, yet he still exports the tickets by hand and pastes them into each chat. He wants Claude to get them from the external service.

Two features of the Claude apps are involved, with different purposes. Skills are task-specific procedures that Claude loads when a request matches, and his summary instructions are that kind of thing. MCP connectors are connections that let Claude reach external services and data, which is the piece he is missing.

If the need is access to an outside service, he looks for an MCP connector, and if it's a procedure for doing a task, he looks for a skill. The two can work together: partner skills from Anthropic's partners are built for their MCP connectors, and plugins package skills with connectors, commands, and agents.